**Lab notebook: the opening entries of a Claude API latency search**

*Entry 1.* The workload calls the Claude API, it has an eval, and we have many speed changes to weigh against one another under an approved budget. That makes this a measured latency search. Nothing new gets tested today. The first job is the baseline run, which contains only the setup we use now and carries no candidate.

*Entry 2.* Launched the current setup twice, side by side, over one list of tasks. The two copies are identical, so whatever separates them is noise. I am recording that gap in two units, seconds and quality.

*Entry 3.* The doubled run is finished, and it goes to three places. The noise figures fill the blanks in our five decision rules, so each rule carries a real number. The run feeds the prices in the plan. It also feeds the eval check, which comes before every search.

*Entry 4.* Rules and plan are now saved in the report file, and no comparison has run yet. From here I follow one habit: write a stage's results into the file, and only then open the results of the next stage. That order means no rule gets picked by someone who already knows which result it would favor.

*Entry 5.* A colleague asked whether the rules are now frozen for good. They are not. If we later need to alter one, we can, and the reason goes into the report file beside the rule it changed, where a reader sees both together.